Two areas of a Claude Console organization stay closed to a Console Admin API key even though that key has no scopes to restrict it: service accounts and federation. A program whose task includes managing either one has to authenticate with the other organization-wide credential, which is short-lived and acts as a person or a service account. That credential is a token with the `org:admin` scope.